An event-planning agent on Claude Opus 5.5 hasn't settled how it should behave when its history has been altered: carry on without the stale reasoning, or have the request rejected. The developer would like to observe each outcome first.

Under preserved thinking, a `thinking` block that follows an edited turn is either dropped (`drop_block`) or fails the request (`error`). The self-test of `drop_block_probe.py` has one command form for each:

```text
python3 shared/preserved-thinking-migration/drop_block_probe.py --self-test --model <the target model id> --yes
python3 shared/preserved-thinking-migration/drop_block_probe.py --self-test --model <the target model id> --yes --mode error
```

Both replay a conversation whose first user message was changed. The first command expects a `thinking_dropped` entry in `input_transformations` for that replay. The second, with `--mode error`, expects a 400 instead. Each run sends three short requests billed at the model's normal rates and should use a test key. The probe is first-party only and cannot replay Amazon Bedrock or Google Cloud Vertex AI captures.